**Did a run end since the last idle that counted?**

That question settles how a Claude Managed Agents (beta) client treats an idle produced by its own request in a session with dynamic workflow runs. If the answer is no, ordinary idle handling applies. If the answer is yes, the idle cannot be taken as completion, and the client keeps reading until another one arrives. Interrupts add a stricter condition in the yes case: the only `session.status_idle` worth counting is one that follows the next `user.message` or `user.define_outcome` sent by the client.